Writing a JSON schema by hand and then decoding Claude's reply yourself are two chores that the Claude SDKs can take over. Describe the fields once as a language type. The SDK generates the schema for the request, and the JSON that comes back is parsed into your type. The form of that type depends on the language: PHP uses a `StructuredOutputModel` class, Java a class, C# a record or class, TypeScript a Zod schema, and Go a struct, which is a beta capability. The API feature underneath is JSON outputs (`output_config.format`), part of structured outputs.